**One list can shut a host out, but all lists must let it in**

Excluding a site takes a single list, while permitting one takes agreement. That is how a multiagent session in the Claude Managed Agents beta treats web restrictions that come from more than one agent. When one agent blocks `example.com` and another blocks `example.org` for `web_fetch`, a thread subject to both lists can fetch neither, since `blocked_domains` lists accumulate. Permission works as an intersection: a host left uncovered by even one applicable `allowed_domains` list is out of reach. The same rules govern `web_search`.